Two different cadences are stored in the profile of claude-for-legal's regulatory-legal plugin, published by Anthropic. How often `/reg-feed-watcher` runs its sweep is kept alongside the regulator feeds, the paid feed connectors and the digest channel, in the group called Feed configuration. How often the digest is published is kept with matter workspaces, the tracker for open gaps and the tracker for comment deadlines, in the group called Workflow.